A paralegal at a stock photography company has found one of its images copied onto another site, and she wants to see the complaint's wording before any file lands in the matter folder. The takedown skill in the ip-legal plugin of Anthropic's claude-for-legal repository works that way in send mode, run as `/ip-legal:takedown --send`, which drafts a copyright notice under §512(c)(3) of the DMCA. The skill tells Claude to show the notice as plain text in the chat and to iterate on it before committing anything to disk. The file then goes to `<matter-folder>/takedown/<slug>/notice-v<N>.md`. A .docx is used if the service provider accepts one, though most providers accept pasted text or a web-form submission. The content is meant to be pasted into the provider's DMCA intake form or sent to its designated agent.